**Limits of the Code Modernization deny rule**

The deny rule `Edit(/legacy/**)` recommended for the Code Modernization plugin covers Claude's file tools and the shell commands it recognizes. It does not cover a script that opens files itself. The README therefore advises keeping Bash on a prompted permission mode for `uplift` step 5b and `reimagine` phase E, the two steps that fan out many writing agents at once. Even in accept-edits mode, shell commands still ask: `python3` scripts, `scc`, `rsync`, build and test commands, and anything outside the workspace. Allow rules can be added for the trusted ones.